**Note to a New Colleague: How We Prompt Claude for Venue Comparisons**

Hi Priya,

You will be maintaining the prompt that has Claude write up event venues. It borrows its layout from Anthropic's market-intelligence example of constraining with examples, a technique in which the prompt includes a sample of the wanted output.

```text
Your task is to analyze data about event venues. Here is our venue data:
<data>
{{DATA}}
</data>

Output following this example format:

<venue>
  <name>Sample Hall</name>
  <overview>A 50-word summary.</overview>
  <assessment>
    <pros>- Bullet points</pros>
    <cons>- Bullet points</cons>
  </assessment>
  <recommendation>A 30-word recommendation.</recommendation>
</venue>

Now, analyze Harbor Loft and Mill House using this format.
```

The raw material goes where `{{DATA}}` sits, inside `<data>`, and the sample stays apart under its own lead-in line. The final sentence names the subjects, just as the original finishes with "Now, analyze AcmeGiant and AcmeDataCo using this format."

Sample Hall is not a real client, and you do not need to write a full profile for it. The original does the same thing with `<name>Rival Inc</name>` and brief field descriptions that ask for 50 words in `<overview>` and 30 in `<strategy>`.

Our `<assessment>` block copies the idea of the original's `<swot>` tag, which nests `<strengths>`, `<weaknesses>`, `<opportunities>` and `<threats>`, each with the hint "- Bullet points". Claude answered that prompt with bulleted lists in all four tags for both companies.

Keep in mind that the sample governs appearance. If we later build a chatbot that must answer venue questions from the same facts each time, the technique for that is retrieval, which gives Claude a fixed information set to answer from.